**Q: Can the main Claude Code conversation itself run as one of my agents, with that agent's prompt and limits? And can I swap it for just one session?**

Yes to both. Claude Code 2.0.59, released December 4, 2025, added the `agent` setting. It configured the main thread with three things taken from a specific agent: its system prompt, its tool restrictions, and its model.

For a one-off change, the same release added the `--agent` CLI flag, which overrides the `agent` setting for the current session. Put your usual choice in the `agent` setting, and pass `--agent` on the command line when a particular session should use a different agent.